**Questions about who can use a custom Agent Skill after it is uploaded**

*I uploaded a Skill through the Skills API. Who has access?*
All members of the workspace do. The Skills API distributes Agent Skills at workspace scope and provides endpoints to upload, version and manage them. Claude Models on Google Cloud (Anthropic managed) handles sharing differently, so the workspace rule should not be assumed there.

*A colleague looked for that Skill on claude.ai and found nothing. Did the upload fail?*
The absence says nothing about the upload. The API, claude.ai and Claude Code are separate surfaces, and custom Skills do not sync among them. A Skill uploaded to the API is not available on claude.ai or in Claude Code.

*Does it work in the other direction?*
No. A custom Skill added on claude.ai or in Claude Code does not appear in the API either. Each surface needs its own upload and its own management.

*We need the Skill in more than one place. Which copy is authoritative?*
The source files in Git are. Keep them as the single source of truth and treat what is deployed on each surface as a copy. A Skill is a directory holding `SKILL.md` and any bundled files, so it fits Git as an ordinary tracked folder.

*What keeps the copies consistent?*
A synchronization process that your organization implements itself. After a fix is uploaded to the API, the copies on claude.ai and in Claude Code stay as they were until your process updates them.

*Is Git still worthwhile if we use only the API?*
Yes. Storing Skill directories in Git gives history tracking, code review through pull requests and rollback capability, regardless of how many surfaces are involved.